Pliant's connector for Claude lists several tools that deal with teams and members in Pliant, a corporate card and spend management platform. They include `create_team`, `add_team_members`, `assign_project_team`, `demote_team_managers`, `deactivate_member`, `deactivate_team` and `delete_teams`. The Pliant listing in the Claude marketplace states that changes made through the connector require the user's approval.